A food truck owner asks what to promote over the next month. He has never picked a report format and wants to see the recommendation at a glance, with the figures that justify it.

The default output of the content-strategy skill in Anthropic's Small Business plugin covers his case. The skill tells Claude to render its 30-day content brief as a visual artifact, meaning an HTML page in the house style.

The page has a set shape. What to promote comes first, as the lead. Each pick carries the reason behind it, with its numbers set in tabular-nums, a style in which digits share one width so figures line up. Each push also states the channel call, that is, where to promote it. The truck owner reads the recommendation first and the supporting numbers beside each item.